A real estate site lets visitors describe their ideal home in a search box powered by Claude. The developer wants to keep free typing but still run a narrowly limited product when offering Enterprise Frontier Safeguards (EFS).

The place to look is the output. Claude Platform calls an offering promptable when instructions and output are both open-ended, and non-promptable when at least one is reliably limited. Output is open-ended if end customers (your own customers) can get Claude to produce nearly anything, such as code, essays, or a video of any scene. Output is limited if they receive only what the product allows, for example listings from your catalog or answers about their own bookings.

A search box that returns only the site's property listings has limited output, provided the product enforces that. If a visitor can get an essay out of it, the output is open-ended.